**Q: I'm building our iPhone app on the Zoom Meeting SDK. Am I right that webinar Q&A goes through its own controller object, and that listing all the questions is a host or panelist thing?**

Correct on both counts. The webinars reference in the Zoom plugin for Claude, found in Anthropic's knowledge-work-plugins repository, gets the controller on iOS with `meetingService.getWebinarQAController()`. A question is submitted with `askQuestion(_, isAnonymous:)`, and `getAllQuestionList()` is marked as the call a host or panelist uses to get the questions.

```swift
let qaController = meetingService.getWebinarQAController()

// Ask question
qaController?.askQuestion("What is the pricing?", isAnonymous: false)

// Get questions (host/panelist)
let questions = qaController?.getAllQuestionList()
```